**How the Claude Office add-ins report that no Claude models were found**

While connecting, the Claude for M365 add-in looks for Claude models on the organization's infrastructure, and a failed search shows up differently by path. If the add-in calls Amazon Bedrock, Google Cloud Vertex AI, or Microsoft Foundry directly, the connection error usually begins with "No Claude model" or "Model unavailable". If requests route through an LLM gateway, sign-in usually doesn't finish and halts at a screen titled "Enter model name". The cause to check depends on the connection path in use.